**First-time founder here. I keep hearing about AWS credits for startups and have no idea whether we qualify. Can the AWS Startup Advisor plugin help me with that, or is it purely technical?**

It covers that question too, according to its listing in the Claude marketplace on claude.com. The listing says AWS Startup Advisor answers your questions about eligibility for AWS Activate credits. It also says the plugin finds startup offers you can use. Credits show up on the technical side as well: the listing names them, together with your stage and your team, as one of the things the plugin's architecture recommendation is fitted to.